Asking the Claude API's server-side summarizer only to "list the files touched so far" can leave out other state a coding agent needs to continue, since that sentence now stands where the default summarization prompt stood. Nothing from the default is merged in. Text written to steer compaction (the summarize-and-continue edit) must itself call for all task-critical state that the default would have preserved. The setting with this override behavior is compaction's custom `instructions` string.